A logistics company tracks its trucks in software that its own developers wrote years ago. Dispatchers export spreadsheets from it and upload them to Claude every morning. Nobody expects a ready-made integration for a system that exists at only one company, so developer Oyelaran is asked what can be built.

Organizations can build their own Claude integrations for proprietary or specialized tools, and there are two routes. One is a custom connector: Oyelaran develops a Remote MCP (Model Context Protocol) server for the tracking system and deploys it, following the web-based connector architecture. The other is a desktop extension, an installable package that he builds with MCPB tooling. His first decision for the company's Claude Enterprise deployment is which form suits the dispatchers: a deployed server or an installable extension.